An export from Dr. Okafor's instrument has a column labeled only with a temperature. It could be a value someone set on the device or a reading of the room. He worries that an automated conversion will pick one meaning silently.

The instrument-data-to-allotrope skill, part of the bio-research plugin in Anthropic's anthropics/knowledge-work-plugins repository, gives Claude an instruction for this case. When Claude is unsure how to map a field to the Allotrope Simple Model (ASM), the standardized format that the skill produces, it should refer to `references/field_classification_guide.md` for guidance. If ambiguity remains, it should confirm with the user rather than guess.

The skill gives two examples of such uncertainty: whether a field is raw data or calculated, and whether it is a device setting or an environmental condition. Dr. Okafor's column is the second kind, so if the guide leaves it unresolved, Claude is told to ask him.